A developer who wants an AI coding agent to have skills for Mixpanel analytics, dashboards, experiments, lexicon, or tracking implementation can look in the Claude marketplace. Those five areas are the ones covered by a single plugin there, described as offering "Mixpanel skills for AI coding agents". Its name is simply Mixpanel, and the marketplace marks it as "Anthropic verified".